**Send file content**, a setting for the beta file checks in Inference hooks (Claude Enterprise), carries a risk when your AI security server refuses large request bodies. Each HTTP `413` reply is a failure, so repeated large uploads can trip the circuit breaker that stops enforcement. Prompts and files then either fail or go uninspected, according to **Failure handling**. The first remedy is making the server accept the full request size. Where that isn't possible, reduce **Largest file size (MB)** until file frames stay under what the server accepts.